**Q: What messages does Claude Code print when it can't open a connection to the API?**

When the TCP connection to the API fails or never completes, Claude Code shows one of these lines. For common connection error codes, it names the kind of failure and keeps the code in parentheses:

```text
Unable to connect to API. Check your internet connection
Connection refused — a firewall or proxy may be blocking it (ConnectionRefused)
Can't reach the API server — check your internet or DNS (ENOTFOUND)
No internet route — check your connection or VPN (EHOSTUNREACH)
Couldn't connect through your proxy (ERR_PROXY_TUNNEL) — the proxy refused the tunnel: check its credentials and that it allows this host
Connection dropped (ECONNRESET)
Request timed out. Check your internet connection and proxy settings
```

Most lines suggest where to check: the firewall or proxy for a refused connection, internet or DNS for `ENOTFOUND`, and the connection or VPN for `EHOSTUNREACH`.